Affinity is a listing on the Claude marketplace, presented with the pitch "Spend more time on your craft by automating repetitive tasks with Claude and Affinity". The listing is built on the Affinity MCP server, the component that connects Claude to the Affinity by Canva desktop app. Through that server, according to the listing, a user can automate repetitive tasks or create new Affinity tools and workflows.